The `data` object in a Claude Managed Agents (beta) webhook payload describes what happened and to which resource. It holds the event `type`, the resource's `id`, an `organization_id` and a `workspace_id`. Around it sit three top-level fields: `type`, whose value is `event`, the event's own `id`, and `created_at`, the time the event occurred. All event types share this layout.

```json
{
  "type": "event",
  "id": "whe_9d5c1f7e...",
  "created_at": "2026-03-18T14:05:22Z",
  "data": {
    "type": "session.status_idled",
    "id": "sesn_01XYZ...",
    "organization_id": "8a3d2f1e-...",
    "workspace_id": "c7b0e4d9-..."
  }
}
```